A prompt cache read on Claude Platform is priced as a share of the model's base input price, and the share depends on the model. Claude Fable 5.2, Claude Mythos 5.2, Claude Fable 5.1, and Claude Mythos 5.1 charge 2.5%. Claude Opus 5.6, Claude Opus 5.5, Claude Sonnet 5.6, and Claude Sonnet 5.5 charge 5%. Other Claude models charge 10%.